**`thread` loses its value when replays dominate**

Sending `thread` on Claude Messages API requests (beta header `message-threads-2026-08-12`) lets later turns carry only new messages. With async tools, that benefit depends on the thread surviving until each call ends. A call that outlives it produces a 404 when its late result, the delayed outcome, is sent, and the full conversation has to be replayed. The guideline follows from frequency: if this would happen to most of your late results, leave `thread` out and send the conversation without it.